`--tools` and `--genome` are two key parameters of nf-core/sarek, and neither has a default in the version 3.7.1 reference of Anthropic's Bio-Research plugin. `--tools` accepts a comma-separated list of tools, such as variant callers and annotators. `--genome` takes a value such as `GRCh38` or `GRCh37`. The single-sample germline command sets both:

```bash
nextflow run nf-core/sarek -r 3.7.1 -profile docker \
    --input samplesheet.csv --outdir results --genome GRCh38 \
    --tools haplotypecaller,snpeff
```